After a freight company pointed its route-planning service at a newer Claude model, every call began failing with a 400. The request still carried a fixed allowance of reasoning tokens, written for an older model. That allowance is `budget_tokens`, a field of the `thinking` object in the Claude Messages API. It has been removed on Fable / Mythos 5, 5.1 and 5.2, on Opus 4.7 and later, and on Sonnet 5 and later, and those models answer with a 400 when it is sent. On Opus 4.6 and Sonnet 4.6 the field is deprecated rather than removed. The fix is to delete `budget_tokens` and switch to adaptive thinking, the recommended mode on all of these models, including the two where the budget is only deprecated:

```json
"thinking": {"type": "adaptive"}
```